**Q: How does `/ip-legal:oss-review` handle separate matters?**

In Anthropic's claude-for-legal `ip-legal` plugin, the `oss-review` skill tells Claude to check `## Matter workspaces` in the practice-level CLAUDE.md. For in-house users the default is `Enabled` set to `✗`, and then practice-level context is used. If workspaces are enabled but no matter is active, Claude asks: "Which matter is this for? Run `/ip-legal:matter-workspace switch <slug>` or say `practice-level`." With an active matter, it loads that matter's `matter.md` for matter-specific context and overrides, and writes outputs to `~/.claude/plugins/config/claude-for-legal/ip-legal/matters/<matter-slug>/`. The skill forbids reading another matter's files unless `Cross-matter context` is `on`.